After a compaction test on Claude Fable 5.1 fails, the first question is where in the request the thinking stopped matching. The Claude API answers at the very start of its error text, which gives the path of the earliest thinking block that did not pass the preserved-thinking prefix check. With `prefix_mismatch_behavior` at `"error"` (a beta setting under `thinking.block_binding`, header `thinking-binding-controls-2026-08-01`), this arrives as an HTTP 400 whose message says that the block is bound to a different conversation. Seeing that wording confirms a prefix check failure.